**Turning a pasted checklist into a command**

Each Friday, a technical writer named Noor pastes the same release-notes instructions into Claude Code from a text file on her desktop.

A Claude Code skill stores that procedure. Every skill needs a `SKILL.md` file with two parts: YAML frontmatter between `---` markers that tells Claude when to use the skill, and markdown content with the instructions Claude follows when the skill runs. Noor saves this as `~/.claude/skills/release-notes/SKILL.md`:

```yaml
---
description: Drafts release notes. Use when the user asks for release notes or a changelog entry.
---

Group the changes into features and fixes, with one plain sentence each.
```

The directory name becomes the command, so she types `/release-notes`. If she set a `name` in the frontmatter, that would become the command instead. The `description` helps Claude decide when to load the skill automatically.